Bringing an Anthropic workspace that already exists under Terraform management takes one command, which pairs the resource address from the configuration with the workspace's ID:

```shell
terraform import anthropic_workspace.example_workspace '<workspace_id>'
```

Here `example_workspace` is the resource's name in the configuration. Terraform can read when the workspace was created (`created_at`) and when it was archived (`archived_at`, `null` while unarchived), both as RFC 3339 datetimes, plus its `id` and `compartment_id`. These read-only attributes belong to `anthropic_workspace` in the Anthropic Terraform provider.